**Q: I'm trying to see the versions of whichever agent comes first in my list, without looking up its ID. Can two `ant` CLI calls be wired together for that?**

They can, with nothing beyond standard shell tools. On a list endpoint, `--transform id --raw-output` emits one bare ID per line, which is a form that `head` and `xargs` consume directly:

```bash
FIRST_AGENT=$(ant beta:agents list --transform id --raw-output | head -1)

ant beta:agents:versions list --agent-id "$FIRST_AGENT" --format jsonl
```

In the first command, `head -1` keeps the top line and the shell stores that ID in `FIRST_AGENT`. The second command passes the variable as `--agent-id` and lists that Claude Managed Agents agent's versions.